**Our spec describes a lead agent with three specialists and never mentions workflows. I was planning to leave them disabled to be safe. Reasonable?**

The recommendation goes the other way. In Claude Managed Agents (beta), any agent that uses other agents should have dynamic workflows on, which lets it write a program that runs many agents in phases in the background. There are two reasons to leave them off: someone has decided not to use workflows, or the agent's cost must be kept down. A spec that is silent on the subject gives neither reason.

Write `"workflows": {"type": "enabled"}` in the `multiagent_20261001` block, add a `system` prompt line about when to start a run, and budget the session, as each agent in a run uses tokens. To opt out, write `{"type": "disabled"}`. Workflows aren't available on Amazon Bedrock.